**Q: I've been poking around the Anthropic Terraform provider all afternoon, and I can see that models have an effort capability. What I really want to know is whether a given model handles the `xhigh` level in particular. Where do I look?**

Look at that level's own flag. In the `anthropic_models` data source of the Anthropic Terraform provider (`anthropics/anthropic`), each effort level is a nested object under `items.capabilities.effort` with a read-only `supported` Boolean:

```
items.capabilities.effort.low.supported
items.capabilities.effort.medium.supported
items.capabilities.effort.high.supported
items.capabilities.effort.xhigh.supported
items.capabilities.effort.max.supported
```

For `xhigh`, read `items.capabilities.effort.xhigh.supported`, and for `max`, read `items.capabilities.effort.max.supported`. The parent's flag, `items.capabilities.effort.supported`, describes the effort capability, while support for an individual level comes from the level's own Boolean.